**`/batch` in Claude Code**

`/batch` is the Claude Code command for a large change that spans the codebase. It decomposes the change into independent units and runs each unit in its own worktree. It is one of the ways to run work in parallel in Claude Code, alongside subagents, which handle side tasks that Claude delegates, and `/background`, which detaches a whole session to run as a background agent.